A property management company has finished moving staff to a new email domain, and a help desk technician named Omar is tidying up. He intends to delete the old addresses, since everyone signs in to Claude through Google and still sees their chats.

He should leave them. In an email domain change under Google Workspace single sign-on for Claude, done with a custom user attribute and without Google directory sync (SCIM), users stay on their existing Claude accounts, and the email address on an existing account can't be changed. Claude therefore still sends account emails, such as data export codes, to the old address. When the primary email is switched to the new domain in Google Workspace, each user's old address is kept as an alias so that those messages have somewhere to arrive. The old domain also stays verified in Claude.